**Reading a 400 from a skill version delete**

When a Claude API request to delete a skill version fails with HTTP status 400, the field to check in the response body is `error.details.error_code`. Two codes are listed for this operation, both with status 400: `organization_on_hold` and `claude_code_key_creator_not_member`. They exist in addition to the general HTTP errors that any method may return. The operation in question is Delete Skill Version, `DELETE /v1/skills/{skill_id}/versions/{version}`, from the beta API reference.